A maintainer on a sporting-goods team edits one skill, one line of the prompt and one tool definition, then asks whether the hosted shopping agent will drift from the library code.

In Anthropic's commerce-agents repository, each piece stays in sync differently. The shopping agent's Managed Agents manifest references `../../skills/`, so the skill edit reaches the next deploy. The system prompt `system.md` is derived from `shopping_agent.prompt`, and the custom tools in `agent.yaml` are derived from `shopping_agent.tools.registry`. To catch drift in those two, the maintainer runs `scripts/check.py`, which compares both with their sources and does the same for the tool lists in the `shopping-agent/managed-agents` README. The MCP server reads its tool descriptions from the registry at startup, so it takes up a changed description the next time it starts.